Before heavier work begins, Claude may need to learn about a machine or prepare it. Adding a directory to the search path takes `export PATH=$PATH:/new/path && echo $PATH`. Line counts and a listing of the CSV files come from `wc -l *.csv && ls -lh *.csv`, while `df -h && free -m` reports on disk and memory. Each is a common request through the Claude API's bash tool, executed by the application in its own shell session.